The API guide that Marguerite maintains as a technical writer has grown untidy. Its navigation needs new entries, an old entry should go, and the wording of several pages is out of date. She wonders whether she could work on both the outline and the text through a conversation with Claude.

Swagger's listing in the Claude marketplace includes tools for both. For the outline there are three table-of-contents tools, and for the text there are two document tools:

```
create_table_of_contents
list_table_of_contents
delete_table_of_contents
get_document
update_document
```

The table-of-contents tools are named for creating, listing and deleting, which lines up with her navigation cleanup. The document tools, `get_document` and `update_document`, are named for retrieving and updating, which lines up with her outdated pages. The listing describes Swagger as a way to work with APIs and documentation through natural conversation.